**Q: I'm new to this. Can Claude actually look at pictures, or is it text only? I've got a pile of product photos I'd like to do something with.**

Claude can look at pictures. Its vision capabilities let you include images in the messages you send through the Claude API and ask Claude to analyze them. You can ask it to describe what is in a photo, compare several images, count the objects in a scene, or carry out a more complex visual analysis task. For your product photos, that could mean sending one and asking for a description, or sending two and asking how they differ. You place the image in a user message together with a text instruction, and Claude replies in text with its analysis.